A language-learning company streams lessons from a TypeScript service and grades homework in a PHP one. Its developers want dashboards that show when Claude declined and what happened next, but so far they only grep log files.

The beta refusal fallback middleware, which retries refused requests using a list of fallback entries, offers a callback in each of these SDKs.

In TypeScript, `onError` runs when a streamed refusal reaches your code. Its `kind` is `no_credit_token`, `chain_exhausted`, or `request_failed`, which gives the dashboard three values to count. Left unset, the option logs the error.

In PHP, `onFallback` runs before each retry and receives the refused message, the entry about to be applied, and that entry's index. It has no default.

The hooks mark different moments: the PHP one precedes a retry, while the TypeScript one reports a refusal delivered to the caller.